**Tool runner entry points, listed by SDK language**

The tool runner, which drives a Claude tool-use loop inside the SDK, hangs off the beta messages client in each language below. Only the spelling varies.

| Language | Call |
|---|---|
| C# | `client.Beta.Messages.ToolRunner()` |
| Go | `client.Beta.Messages.NewToolRunner()` |
| Java | `client.beta().messages().toolRunner()` |
| PHP | `$client->beta->messages->toolRunner()` |
| Python | `client.beta.messages.tool_runner()` |
| TypeScript | `client.beta.messages.toolRunner()` |

Go and C# share the capitalized `client.Beta.Messages` path, but Go alone adds the `New` prefix. Python is the one language that writes the name with an underscore.